The `flow` resource in Zoom Contact Center has write, update and delete OAuth scopes, each mapped to two endpoints in the granular scopes reference of the Zoom plugin (Anthropic's knowledge-work-plugins repository):

| Scope | Endpoints |
|---|---|
| `contact_center:write:flow:admin` | Import a flow; Add flow entry points |
| `contact_center:update:flow:admin` | Edit a flow; Publish a flow |
| `contact_center:delete:flow:admin` | Delete a flow; Remove flow entry points |

Publishing sits under update, while importing sits under write.